**My Bedrock token counter sends `anthropic.claude-opus-5-5`. I figured every cloud wants that `anthropic.` prefix. Do Google Cloud and Foundry?**

They don't use it in the examples for Claude's Token Count API, the endpoint that counts a Message's input tokens without creating it. The requests for Google Cloud (Anthropic managed), Google Cloud (Google managed) and Microsoft Foundry all send the unprefixed model ID:

```json
"model": "claude-opus-5-5"
```

The Amazon Bedrock request is the one that carries the prefix:

```json
"model": "anthropic.claude-opus-5-5"
```

If you copy a Bedrock request body over to either Google Cloud route or to Microsoft Foundry, drop `anthropic.` from the `model` value to match those examples. The unprefixed form is also what the example for `api.anthropic.com` uses.